**Q: Reviewing a pull request for our Claude Managed Agents Python client (async tools enabled). It sends an "allow" confirmation and runs the custom tool on the next line. Any problem?**

Yes, the tool starts too early. For a custom tool call whose `evaluated_permission` is `ask`, sending the confirmation is only the first step:

```python
client.beta.sessions.events.send(session.id, events=[
    {"type": "user.tool_confirmation", "tool_use_id": call.id, "result": "allow"},
])
```

The signal to start the tool is the server's echo of that confirmation. Ask the author to keep the call in a collection of calls that are waiting, go on reading the session's events, and launch the tool when the echo comes back. A custom tool call that arrives with `allow` from the start has no confirmation step, so the client starts it when its `agent.custom_tool_use` event arrives.